The retry wrapper in a florist marketplace's admin service treats every `400` as a malformed body and tells the user to check for typos. One user's edit to Claude's instructions has no typo and still fails.

The service calls the Claude Tag API, which is in beta and available to Claude Enterprise organizations only. The edit targets a Bundle. A request that changes a Bundle's instructions, repositories, plugins, credentials, or domain entries can fail with a Bundle error, and every Bundle error has status `400`. The status therefore can't tell the causes apart, but `error.details.error_code` can. The Bundle codes are `bundle_on_call`, `bundle_attachment_not_supported`, `cmek_operation_unsupported`, and `cmek_not_ruled_out`.

The wrapper should read the code first. The first two point to claude.ai, and the two CMEK (customer-managed encryption keys) codes point to the Anthropic account team.